After an e-commerce company moved its product-description generator behind a new authentication proxy, some Claude API calls began to come back with a 400 error. The request bodies were identical to the old ones. The difference was that the proxy copies a short list of headers, and `anthropic-beta` is not on it.

The failing calls include `thinking.block_binding`, a setting for Claude models with preserved thinking that goes with the `thinking-binding-controls-2026-08-01` beta. A request that still holds the setting but has had its beta header stripped is answered with a 400 error.

The fix is to treat the two as a pair. Any proxy, gateway or library standing between callers and the Claude API should pass along the `anthropic-beta` header and `thinking.block_binding` exactly as the caller sent them, so the team adds the header to the proxy's copy list.